**When "must call a tool" requests begin failing with 400**

Requests that compelled Claude Fable 5 to call a tool are rejected with a 400 error once they target Claude Fable 5.2, and the Claude Mythos 5 to Claude Mythos 5.2 upgrade carries the same break. The offending parameter is `tool_choice` with `{type: "any"}` or `{type: "tool", ...}`. There are two ways forward: `{type: "auto"}` combined with an explicit instruction and `strict: true` on the tools, or JSON outputs. Under customer-managed encryption keys, Claude Fable 5.2 offers neither strict tool use nor JSON outputs.